# Why one search-and-replace will not rename every Claude Haiku 4.5 ID

A repository that deploys to several clouds spells Claude Haiku 4.5 in several ways, and swapping `4-5` for `5-5` leaves broken strings behind. The date suffixes and version tails have to disappear as well, because `claude-haiku-5-5` is a fixed ID that has no date suffix and no separate alias.

Consider an application's own settings file before the change:

```json
{
  "claude_api": "claude-haiku-4-5-20251001",
  "bedrock_runtime": "global.anthropic.claude-haiku-4-5-20251001-v1:0",
  "bedrock_mantle": "anthropic.claude-haiku-4-5",
  "claude_platform_on_aws": "claude-haiku-4-5",
  "google_anthropic_managed": "claude-haiku-4-5-20251001",
  "google_managed": "claude-haiku-4-5@20251001",
  "microsoft_foundry": "claude-haiku-4-5"
}
```

The correct Claude Haiku 5.5 version reads:

```json
{
  "claude_api": "claude-haiku-5-5",
  "bedrock_runtime": "global.anthropic.claude-haiku-5-5",
  "bedrock_mantle": "anthropic.claude-haiku-5-5",
  "claude_platform_on_aws": "claude-haiku-5-5",
  "google_anthropic_managed": "claude-haiku-5-5",
  "google_managed": "claude-haiku-5-5",
  "microsoft_foundry": "claude-haiku-5-5"
}
```

Five of the seven entries collapse to the same plain string: the Claude API, Claude Platform on AWS, Microsoft Foundry, and both variants of Claude Models on Google Cloud (Anthropic managed and Google managed). The Claude API entry might also have held the shorter `claude-haiku-4-5`, and it maps to the same new value. Only the two Amazon Bedrock endpoints keep a prefix. On `bedrock-runtime`, both the old and new models accept a regional prefix in place of `global.`, so a search should also catch IDs that start with a region. On `bedrock-mantle`, the ID begins with `anthropic.`.

Renaming the model does not carry over a capacity commitment. Priority Tier is not supported on Claude Haiku 5.5, so any organization with a Priority Tier commitment on Claude Haiku 4.5 needs a separate capacity plan.